`$event->delta->partialJSON` gives PHP code one fragment of a tool call's input while a Claude API response is still streaming. In the Anthropic PHP SDK, the property is read on a delta of type `InputJSONDelta`, a delta being the partial content attached to a stream event. Its purpose is live display of the input as it arrives. The spelling matters: `JSON` is written entirely in capitals. With `->beta->messages`, the delta class is the `Beta`-prefixed one in `Anthropic\Beta\Messages`.

```php
// when $event->delta is an InputJSONDelta
echo $event->delta->partialJSON;
```